Beginning + Additions - Deductions = Ending is the pattern a complete roll-forward follows in a financial model's supporting schedule. Each period should also open at the balance where the previous one closed, the schedule's totals should agree with line items on the main statements, and its calculations should use the same assumptions as the Assumptions tab. These four supporting schedule checks close Step 4 of 3-statement-model, Anthropic's skill for Claude in the anthropics/financial-services GitHub repository.